The Zoom plugin is a partner-built Claude plugin kept in the anthropics/knowledge-work-plugins repository on GitHub, under `partner-built/zoom-plugin`. It is meant for planning, building and debugging Zoom integrations. Among its skills is video-sdk, which includes a troubleshooting reference at `skills/video-sdk/references/troubleshooting.md`. That reference lists common Zoom Video SDK issues with possible causes and solutions, and it covers the Video SDK across all platforms.